**The HIPAA-ready version of Claude**

Anthropic offers a HIPAA-ready version of Claude for organizations that choose to process protected health information (PHI) through Claude. It exists on Enterprise plans only, and both self-serve and sales-assisted Enterprise plans qualify. Team plans can't enable HIPAA, and neither can the individual plans: Free, Pro, Max, and Ultra.

The offering has three parts: a Business Associate Agreement (BAA), functionality, and safeguards, all designed to support an organization's HIPAA compliance requirements. One question settles whether an organization needs it: will PHI be processed through Claude? If the answer is yes, the organization needs the HIPAA-ready offering with a BAA.

The intended customers are HIPAA-covered entities and their business associates:

- Healthcare providers, such as hospitals, clinics, and physicians
- Health plans and insurers
- Healthcare data processors
- Business associates that handle PHI on behalf of covered entities
- Other HIPAA-regulated entities

Many features of a standard Enterprise plan are included in the HIPAA-ready offering, but turning HIPAA on does not place all of them under the BAA. Each feature falls into one of three categories:

1. Covered by the BAA
2. Available but not covered
3. Disabled

The second category needs the most attention, because a feature in it is still available even though the BAA does not extend to it. PHI should be processed only through covered features. Administrators therefore need to know the category of each feature and configure the workspace to match. The authoritative list of feature statuses is the Implementation Guide for HIPAA Entities on the Anthropic Trust Center.